Before an integration calls the Remote.com REST API, it has to authenticate and get access tokens, and the developer faces a choice between OAuth for partners and an API token for customers. In the Remote.com plugin from the Claude marketplace, the skill intended for that decision, and for setting up API access in general, is `remote-api-auth`.